The policy-monitor skill in the privacy-legal plugin of anthropics/claude-for-legal holds that privacy policies drift from practice in a single direction: "practice moves forward, policy stays behind." It gives three examples. A privacy impact assessment (PIA) approves a new data category. A data processing agreement (DPA) is signed with a subprocessor that is not listed anywhere. A triage result marks a new use case as conditional on a disclosure that the policy does not yet make.